Nobody is watching an overnight Claude Managed Agents job, and a tool call pauses for approval. The right answer in that case is `"deny"`; approving every paused call is never the right policy. On attended runs, the developer's code can ask a person or apply a rule and reply `"allow"` or `"deny"`. Either reply is sent from TypeScript as the `result` of a `user.tool_confirmation` event that names the paused event's ID.

```typescript
await client.beta.sessions.events.send(session.id, {
  events: [
    { type: "user.tool_confirmation", tool_use_id: event.id, result: "deny" },
  ],
});
```